A coding bootcamp instructor is planning a week on online payments with Stripe. Her students get stuck in three ways: they can't interpret failures, they don't know which practice card numbers to use, and they can't tell which interfaces are current.

The listing for the Stripe plugin in the Claude plugin marketplace names three key features that match these problems. The first is error explanation, with code examples in the user's programming language. The second is test card references organized by scenario. The third is guidance on modern Stripe APIs such as CheckoutSessions, PaymentIntents and the Billing APIs.

Students reach the first with `/explain-error` followed by a Stripe error code or message, and the second with `/test-cards`. For the third, they ask Claude about Stripe best practices when implementing a payment flow.